Before a budget meeting, the operations director of a travel booking company has to explain in a few lines what an AI model would change for his support team. His messages arrive in many languages, land in the wrong queues, and take too long to close.

Anthropic's customer support solutions page lists three benefits of Claude for support teams, and they line up with his problems. The first is helping customers faster with intelligent conversation routing, meaning each conversation is directed to the right place. The second is delivering personalized responses in any language, across any channel. The third is cutting resolution times and support costs while increasing customer satisfaction. These are Anthropic's own claims about Claude, so in his notes for the meeting he should present them as the vendor's stated benefits.